**Deal folder access in the Claude desktop app**

Giving Claude access to the deal folder in the Claude desktop app is one of two ways to supply context for credit underwriting. With that access, Claude reads the underwriting workbook from the folder. The alternative is to drag the files into the conversation: the underwriting workbook, the borrower's financial statements and the covenant package. Either route provides the material for the ratio analysis and policy check that come before any cells are edited in Claude for Excel.